**I'm new to this. We run everything in us-east-1, so what do I add to make the agent server store credentials in AWS?**

Three keys in the settings file of your self-hosted Claude Managed Agents server do it:

```yaml
secret_store:
  type: aws_secrets_manager
  region: us-east-1
  prefix: cma-server/prod/
```

`type` picks AWS Secrets Manager, `region` names the AWS region, and `prefix` is the name prefix that you reserve for the server. The server then writes each new vault credential's secret under `cma-server/prod/`, and its database stores only a reference.

Treat `region` and `prefix` as one-time choices: after a change to either, the server doesn't find its earlier secrets until the old values return. Run `cma-server validate-store` before the first start.